**The longer-fence rule for eval cases**

The longer-fence rule says that the markdown fence around an eval case, the line of backticks that opens and closes the block, must be longer than any run of backticks in the case's text. It matters when a Claude app's inputs are listed for review, since a line of backticks inside a case could otherwise close the block early. A case containing three backticks needs at least four:

`````markdown
````
Why does this fail?
```
print(total
```
````
`````